SDK tracing is one of the two forms of OpenTelemetry support on Claude Platform, the other being API tracing. Setup has two parts: running the install command for the developer's programming language and setting up a tracer provider. The install command is specific to each language. Configuration of SDK tracing is done through SDK options and through environment variables.